A print shop's order agent drives layout software through the `computer_20251124` tool on the Claude API, and its quoting path consults an advisor model from an earlier generation. The owner's developer wants to replay recordings of both on Claude Fable 5.2 to find preserved-thinking breaks, the points where an edit to `system`, `tools` or earlier messages invalidates later `thinking` blocks.

Neither recording will replay there. Claude Fable 5.2 returns a 400 for the `computer_20251124` tool off Amazon Bedrock, and for any advisor other than `claude-fable-5-2` or `claude-mythos-5-2`. A captured request can't be converted around either one. That traffic is measured on the model it currently runs on instead, provided that model runs the preserved-thinking check. Only models with preserved thinking do, for example Claude Opus 5.5.